**`cma_ph_`: the start of a sandbox placeholder**

`cma_ph_` begins the value that a self-hosted Claude Managed Agents sandbox stores in the variable of an environment variable credential. For a credential named `GITHUB_TOKEN`, this command prints such a placeholder rather than the token:

```bash
printenv GITHUB_TOKEN
```

The real token enters the picture at the egress gateway. When the agent's command sends the placeholder in a request header to a host that the credential lists, the gateway replaces it. By default, that header is `Authorization`.